**Verifying a gateway setup in Claude Desktop on 3P**

Real sessions are tried against a self-hosted LLM gateway by messaging Claude in both tabs of Claude Desktop on third-party (3P), the Claude tab and the Code tab. Before that, the configuration has to be put into effect on the device with **Apply Changes** and **Save & Restart**. Testing also covers Auto mode checks. For a single test request to the gateway, the configuration window has a button labeled **Test connection**.